**Handover conversation: maintaining Claude OpenTelemetry destinations from the command line**

An engineer taking over telemetry asked her predecessor about destinations, the entries that give the Claude API an observability platform's OTLP endpoint and credentials.

*"I signed in to the `ant` CLI with `--profile` to do admin work. Did that touch anything else?"*

It did. That profile is now the active one, so any SDK client or `ant` command that names no profile uses it. The exception is when `ANTHROPIC_API_KEY` is set. The sign-in printed the previous profile's name; pass that to `ant profile activate` when you finish.

*"Do I sign in the same way for our organization on Claude Models on Google Cloud (Anthropic managed)?"*

No. Use Google Cloud credentials there, with the SDK, the CLI, or HTTP requests. Don't run `ant auth login`, and clear CLI credentials such as `--profile` and `ANTHROPIC_API_KEY`. For cURL, the base URL is the one for organization-level routes, which ends in `/claudeOrganization/invoke`.

*"What can I do through the API besides creating a destination?"*

List, test, change, or delete destinations, and add or remove a single workspace. When you create one, give `traces.max_content_bytes` a byte size that the observability platform accepts. C# and Go call it `Traces.MaxContentBytes`; Java and PHP call it `traces.maxContentBytes`.

*"The observability key in the destination's headers gets rotated by a job. What does the job authenticate with on the Claude API?"*

An `org:admin` token for a service account with the admin role, rather than an API key. If the API refuses a key, the update doesn't happen and the destination holds on to the old credentials. Deliveries then fail once the observability platform revokes them.